**Q: I'm planning to deploy sentry-autofix and assumed I'd need a database to track which issues are being fixed, so retries and restarts don't cause trouble. Which one does it use?**

None. The host in the sentry-autofix quickstart from anthropics/claude-quickstarts stores nothing. Its state lives in the Claude Managed Agents sessions: a session's metadata says which Sentry issue it is for, and the session's event log says how far the fix got. Webhook retries from Sentry don't start a second fix. If the host restarts in the middle of a fix, it picks the session back up the next time that issue is delivered, or when you run `npm run fix` for it:

```bash
npm run fix -- SHOP-1A
```

Here `SHOP-1A` is the issue's Sentry short ID.